**Bluefish in the Claude Marketplace: An Overview**

Bluefish is a plugin listed in the Claude marketplace at claude.com/marketplace/plugins/bluefish. Its tagline is "Agentic Marketing for the Fortune 500," and its stated purpose is to bring Bluefish data directly into Claude so that AI marketing decisions are grounded in that data.

The listing describes the plugin's use in two stages, diagnosis followed by production.

In the diagnostic stage, according to the listing, a user working in Claude can see why three brand measures moved: visibility, favorability and accuracy. The user can also see which sources drove the change and where competitors are gaining. Together these cover the cause of a shift, the material behind it and the competitive picture around it.

In the production stage, the listing says that this same signal can be used to build three kinds of deliverable:

- content briefs
- campaign recommendations
- executive reports

These can be benchmarked along any of three dimensions that the listing names: channel, product line or audience.

The order matters in the listing's account. Bluefish data first explains a movement in a brand's standing, and the briefs, recommendations and reports are then built from that explanation, with both steps taking place inside Claude. These capabilities are claims made in Bluefish's marketplace listing.